**Finding out whether Claude picked up your instructions**

A museum educator uploaded instructions for writing exhibit labels to claude.ai and turned them on. Some labels follow the house format and others ignore it, and he can't tell whether Claude is using his instructions at all.

He wrote a custom skill, a folder whose `SKILL.md` file holds instructions along with a `description` that Claude reads to decide when the skill applies. To confirm that it loads when it should, he sends prompts that ought to trigger it, such as "write a wall label for this vase", and reviews Claude's thinking to see whether Claude is loading the skill.

If Claude isn't using the skill when he expects it to, the part to iterate on is the description. He revises it so that it says when the skill applies and includes the words his requests use, then tries the prompts again.